**`--capacity 1` with a per-runner memory limit in Claude Code self-hosted environments**

`--capacity 1` restricts a Claude Code self-hosted runner to a single session at a time. Paired with a memory limit on that runner, set to one session's memory, it stops one session from ending the others when memory runs out. The kernel kills processes only inside the container or systemd unit that reached its limit. Above a capacity of one, sessions share a single limit, and the kernel doesn't choose by session which processes to kill. Self-hosted environments are in public beta on Team and Enterprise plans.